**Raw responses on `anthropic` 1.x: anything to fix?**

*We use `with_raw_response` in a few places and import a type from `_legacy_response`.*

That import has to change. `LegacyAPIResponse` is a removed class in the `anthropic` Python SDK 1.x, so any annotation or import that names `LegacyAPIResponse` or `_legacy_response` must be rewritten when you upgrade from 0.x.

The raw-response call sites need review as well, including those that never mention the class by name. Three searches cover both groups:

```bash
rg -n -F "with_raw_response"
rg -n -F "LegacyAPIResponse"
rg -n -F "_legacy_response"
```

Keep the hit list and re-run the searches when the edits are done. With 1.x installed, `pyright` or `mypy` gives you a second check on the result.